Colleagues from five departments keep asking Amara, a financial analyst, for her variance-report workflow in Claude. She isn't an owner, and she would like one central place where coworkers can find it.

Publishing the skill to the organization fits her case on Claude Team and Enterprise plans. A skill is a packaged workflow that Claude can use. Any user can publish one if the organization's **Publishing** setting is on, and a published skill appears in the organization library. When Publishing is set to "Requires review," Amara's skill needs owner approval first. Whether recipients can later remove it isn't fixed: it depends on how an owner offers it. On the "Inventory" tab of **Organization settings > Plugins & skills**, the Default access choices are Available to install, Installed by default, Not available, and Required.